Boundary-setting instructions tell Claude Fable 5 when to assess and when to act. If the user is describing a problem, asking a question or thinking out loud, the deliverable is an assessment, and a fix waits until one is requested. A second part covers commands, because a signal that pattern-matches a known failure may have a different cause:

```text
Before running a command that changes system state (restarts, deletes, config edits), check that the evidence actually supports that specific action.
```